# Decision guide: which RBAC Role field answers which question?

In a Claude Enterprise organization, the Claude API's List RBAC Roles endpoint (`GET /v1/organizations/rbac_roles`, beta organization API) returns BetaRBACRole objects. Other organization types don't have access to the RBAC Roles API. Every object carries `type`, `id`, `created_at`, `display_name`, `source` and `updated_at`. The questions below point to the field to consult.

**Can our administrators change or delete this role?** Read `source.type`.

- If it is `"custom"`, the answer is yes: the organization's administrators may both change and delete the role.
- If it is `"built_in"`, the answer is no. Anthropic provisions such roles, and administrators have no ability to change or remove them.
- If it is anything else, draw no conclusion, since new values may be added and they should not be treated as `custom`.

**What kind of object is this?** Read the top-level `type`, which for a role is always `"rbac_role"`. It is a different field from `source.type` and says nothing about whether the role is built-in or custom.

**When did the role come into existence?** Read `created_at`.

**When was it last modified?** Read `updated_at`. This field and `created_at` are both RFC 3339 datetime strings, such as `"2024-10-30T23:58:27.427722Z"`, so one RFC 3339 parser serves both.

**What is the role called?** Read `display_name`, keeping in mind that Anthropic may rename built-in roles.

**What should be stored to find the role later?** Store `id`.